**The visual is almost what I wanted**

*Q: Claude's interactive chart is about 90% there but skips a concept I care about. Am I stuck with the first version?*

You aren't. When a visual that Claude builds in a Claude.ai chat is close but missing something, tell Claude what to adjust and it redraws the visual. Typical requests include adding a second variable, making a simpler version, or adding a toggle for a concept that the first pass left out, which sounds like your case. Name the concept and ask for a toggle. Going back and forth this way is how you reach the version that matches the thing you're trying to get a feel for.